**We have an old internal dashboard and a legacy portal that Claude can't connect to directly. What kind of task is Background mode actually meant for?**

Those two are the examples Anthropic itself gives. According to Anthropic, Background mode for Claude's computer use is intended for tasks that don't have a connector, such as an internal dashboard or a legacy portal. Where no connector links Claude to a tool, Claude can work through the app on your Mac by clicking, typing, and opening apps, and Background mode lets it do so while you use another window. It launched in beta on September 2, 2026, on Pro and Max plans.